**Reading and updating an organization's plugin marketplaces**

Hannah has just taken over as administrator at an architecture firm. The handover note mentions "a couple of add-on catalogs" without listing them, and one of them apparently needs an edit.

These are plugin marketplaces, and the Anthropic TypeScript SDK exposes them in beta as `client.beta.organization.pluginMarketplaces`. Hannah starts with `list({ ...params })`, which calls GET /v1/organizations/plugin_marketplaces and returns a `BetaPluginMarketplacesPageCursor`. For a single marketplace, `retrieve(marketplaceID, { ...params })` calls GET /v1/organizations/plugin_marketplaces/{marketplace_id}, and `update(marketplaceID, { ...params })` sends a POST to the same path. Each of those two returns a `BetaPluginMarketplace`.

```ts
const marketplaces = await client.beta.organization.pluginMarketplaces.list({ ...params });
const updated = await client.beta.organization.pluginMarketplaces.update(marketplaceID, { ...params });
```

Here `client` is the SDK client, and `params` represents the parameters of each request.